# Worked example: one inbound provider deal at Curative

Gwen is the provider-contracting agent at the health insurer Curative. It carries a deal from initial outreach to signature, for inbound and outbound leads alike. The steps below trace an inbound lead as Anthropic described the process on November 10, 2026.

1. **A run begins.** A medical practice fills in the form on Curative's website. The Gwen run that takes the lead handles this provider and no other, mostly on Claude Opus, so nothing from other deals influences it.
2. **Gwen proposes rates.** It researches the practice and builds its offer on a purchased claims data set and on the price-transparency files that payers are now required to publish. It shows the practice this market rate data to help the negotiation along.
3. **The judge reads the message.** Before any communication goes out, a judge agent running on Claude Haiku checks it. If the judge blocks a message, it comes back with the reason, and Gwen can rewrite it and try again. Curative added this check after Gwen copied providers on internal notes about how high it could go.
4. **The practice marks up the contract.** Gwen compares these proposed edits, called redlines, with Curative's policy document. It then writes Python that merges the changes from both sides into a final document.
5. **The contract is signed.** The path from form to signature can be as quick as an hour.
6. **Other agents take over.** A separate credentialing agent checks the provider's licenses, and agents load the provider's data and contract so that claims can price against it.

An outbound deal takes more persistence, because practices are busy. Some providers answer only after the fourteenth email and the ninth fax.